A tester on a customer support team asks what a caller should see while a video call is still connecting, after it fails, or when the caller is not connected at all.

The Zoom plugin's complete `VideoCall` example for `@zoom/videosdk-react` answers with three early returns, placed before the call interface is rendered. They use the values returned by the `useSession` hook:

```tsx
if (isLoading) {
  return <div className="loading">Joining session...</div>;
}

if (isError) {
  return <div className="error">Error: {error?.message}</div>;
}

if (!isInSession) {
  return <div>Not in session</div>;
}
```

`isLoading` is true while the join is in progress, so the caller reads "Joining session...". When `isError` is true, the page prints "Error:" followed by the message of the `error` object. If neither applies and `isInSession` is false, the text is "Not in session". The video grid and controls appear only after all three checks have been passed, which gives the tester three screens to verify.